**Lab exercise: a recipe lookup script with `voyage-4`**

*Goal.* Write a Python script that returns the recipe description closest in meaning to a cook's question. You will use embeddings (vectors that represent text) from Voyage AI by MongoDB, a third-party provider, as Anthropic has no embedding model.

*Preparation.* Run the two commands below. The exercise assumes a model API key from MongoDB Atlas, and such keys need `voyageai` version 0.3.7 or newer.

```bash
pip install -U voyageai
export VOYAGE_API_KEY="<your model API key>"
```

*Part 1: create the client and index the recipes.* `voyageai.Client()` finds the key in `VOYAGE_API_KEY` by itself. Passing `api_key="<your model API key>"` to the constructor is the alternative.

```python
import numpy as np
import voyageai

vo = voyageai.Client()

documents = [
    "Lentil soup simmered with cumin and carrots.",
    "Sourdough loaf baked after an overnight rise.",
    "Lemon tart with a shortcrust base.",
]
doc_embds = vo.embed(documents, model="voyage-4", input_type="document").embeddings
```

*Part 2: embed the question and pick a winner.*

```python
query = "What can I make for dessert?"
query_embd = vo.embed([query], model="voyage-4", input_type="query").embeddings[0]

similarities = np.dot(doc_embds, query_embd)
print(documents[np.argmax(similarities)])
```

*Review questions.*

1. Why do the two `embed()` calls differ? The recipes are the corpus, so they take `input_type="document"`. The question is what you search with, so it takes `input_type="query"`.
2. Why the brackets around `query`? The question is passed as a list holding one string, and `.embeddings[0]` selects the one vector that comes back.
3. What does the last line print? It prints the recipe whose vector has the largest dot product with the question's vector, which is the nearest neighbor.